**Pre-launch checklist: a contract-drafting assistant with thinking and prompt caching**

This list is for a Claude API application that turns on thinking (reasoning before the answer) and prompt caching (reuse of prompt content across requests).

- [ ] **The platform supports it.** Thinking context and caching is stable on the Claude API, Claude Platform on AWS, Amazon Bedrock and its bedrock-runtime variant, Microsoft Foundry, and Claude Models on Google Cloud in the Anthropic managed and Google managed forms. It is eligible for zero data retention (ZDR); restrictions apply to Covered Models.
- [ ] **Thinking settings are fixed per conversation.** These settings and the effort level belong to the prompt, so altering them alters what is cached. Budget as though a new thinking type, budget or top-level effort invalidates the whole cache.
- [ ] **No code path varies `thinking.type` or `budget_tokens` by accident.** Either change misses the cache for messages. Tools and system prompt can miss too, depending on the model.
- [ ] **Harmless changes are not blocked.** Switching `display` keeps cached tools, system prompt and messages. So does stating a value that equals its default.
- [ ] **Cache duration matches task length.** Drafts that need long thinking can outlast the 5-minute cache. The 1-hour cache duration keeps hits across them.
- [ ] **Overflow is handled in the response.** A request whose input plus `max_tokens` is larger than the context window is accepted. Generation that reaches the limit ends with a `stop_reason` of `model_context_window_exceeded`, so the application has to check for that value.
- [ ] **Large conversations are measured first.** Token counting gives the size of a conversation before it is sent.